`disableLocalConfigCache` is a boolean Claude Desktop configuration key, `false` by default and available since version 2.7032.0. When it is on, the app keeps only the organization ID and restrictions on disk between launches, and not the organization's name or anything the organization has allowed. An earlier copy on the device is cut down at the next launch that reaches the Admin Console. Only the Enterprise Admin Console can set this key. Claude Desktop ignores it in a mobile device management (MDM) profile, in the local configuration file and in a bootstrap server's response.